**Troubleshooting access problems in the Claude for Government tenant admin portal**

The tenant admin portal is where an agency manages its Claude for Government deployment across all of its organizations. The entries below cover four situations and where to take each one.

**"I own an organization, but I can't open the tenant admin portal."**
The portal opens only for tenant administrators. They are a specific list of people kept on the **Admins** page, and no role inside an organization puts a person on that list. Ask someone who is already a tenant administrator to add you on the **Admins** page.

**"The Billing tab isn't in my navigation."**
Not every tab is shown to every tenant. Some of them, **Billing** among them, appear in the navigation only when they are available to your tenant.

**"One of our staff cannot sign in."**
A tenant administrator can find the reason on the **Identity and access** page. The same page is where single sign-on is connected, where the SCIM provisioning token is managed, and where the routing rules that place users into organizations are written.

**"An organization isn't able to use Claude yet."**
The **Readiness** page is built for this question. It shows what is blocking the tenant's organizations from using Claude and indicates where each item is resolved.

The last two entries both involve pages inside the tenant admin portal. An organization owner who is not on the tenant administrator list will need a tenant administrator to look at those pages, or will need to be added to the list first.